Session isolation is one of Claude Cowork's layered protections. Claude's work runs in an isolated environment on Anthropic's servers, separate from your computer and your network, and shell commands and any code Claude writes execute inside that environment. The protection has a limit. Isolation protects your computer, but it doesn't change what Claude can read or do through the access you have granted.